**Q: If someone on my team adds a person to a workspace or makes a new API key, how does the Claude Platform Compliance API classify that?**

Both fall under "admin and system activities," one of the two activity categories the Compliance API tracked when Anthropic announced it for the Claude Platform on March 30, 2026. The category covers actions that modify access to resources or the configuration of resources. Anthropic's examples are adding a member to a workspace, creating an API key, updating account settings, and modifying entity access. Actions on resource data, such as creating a file, belong to the other category, resource activities.